The sandbox network proxy handles network access for shell commands in Claude Code's Bash sandbox, but some programs ignore it, including plain `ssh`, `dig`, and most database drivers. Their connections fail even when the host is allowed, with errors such as `Network is unreachable`, `Could not resolve host`, or `Operation not permitted`. To fix this, add a pattern that matches the command to `sandbox.excludedCommands`. A matching command can run unsandboxed, with the same access to files and hosts that you have, so keep the pattern narrow.